The amount check in the `crm-autopilot` cleanup checklist, part of Anthropic's small-business plugin, flags a deal when the latest email or meeting mentions a different deal size. Qualifying evidence is explicit revised pricing in a pricing email, expanded scope in a meeting, or reduced scope the customer accepted. The skill tells Claude to propose an updated value for HubSpot's `amount` field, shown as current → proposed. On Salesforce, `Amount` is flag only and never written.